Two teams at a logistics company share one Claude Platform organization. One builds a route-cost simulator and the other a parcel-volume forecaster, and both have Claude run Python in Anthropic's sandbox without any web tools. Finance asks when this starts costing money.

The code execution tool gives each organization 1,550 free hours of usage per month. The allowance belongs to the organization, so both products count against the same hours. Past 1,550 hours, usage costs $0.05 USD per hour, per container. If the teams together use 2,000 container hours in a month, 450 are billable, which comes to $22.50 on top of token costs.

Execution time carries a 5-minute minimum, which matters for short jobs. These charges don't apply to requests that include `web_search_20260209` or `web_fetch_20260209` (or later versions), where code execution is free beyond tokens.